"The Quality Register was not updated." A user of Claude for Manufacturing sees that line when the `Artifact` or `ArtifactData` tools are not available during a nonconformance write-up. The nonconformance report (NCR) comes out the same as ever, but the Quality page appears in the conversation and covers only the NCR at hand. Any close request made in that run goes unrecorded, which the reply states. The skill responsible for this behavior is `ncr-writeup`.